Hana, a QA engineer at a video-review company, connected her account to the company's Claude connector after breakfast. An hour later a developer put her on the server's list of testers for a new tool that returns exported clips. She still can't see the tool.

The likely cause is the order of those two steps. Claude can keep an account's `tools/list` response, the list of tools that an MCP server offers, for up to about six hours. Because Hana connected first, the new tool can take that long to appear for her.

When a server shows a new file transfer tool only to test accounts, the developer should add each test account on the server before that account connects to the connector. File transfers between Claude and connector tools use an experimental MCP extension, `io.modelcontextprotocol/files`, so breaking changes are expected.